**I'd like my tool to show "bad ID," "no access," or "feature off" depending on the 404 from the Compliance API organization settings call. Which field distinguishes them?**

None does, and that is intentional. `GET /v1/compliance/organizations/{organization_id}/settings` returns the same `not_found_error` body in three cases: the ID is not an organization your key covers, the ID is not a valid UUID, or the endpoint is not enabled for your parent organization.

```text
organization `91012d09-e48b-438e-a489-1bebfd8fa6f9` not found in this organization's hierarchy
```

The identical body keeps a 404 from revealing whether an organization exists. Your tool can narrow it down by checking the ID against List organizations. If a known-good ID still gets the 404, the settings endpoint is not enabled for your parent organization, and you should contact your Anthropic representative.